Getting marketing copy for several audiences without deciding in advance which versions to write requires a system that picks its own subtasks. In a Claude Cookbook example published on December 19, 2024, a request about an eco-friendly water bottle yielded a technical specification sheet, a lifestyle-emotional piece and a benefit-practical piece. A planning LLM selected those angles from the input, and separate worker LLMs wrote each one. This input-dependent way of splitting up work is called the orchestrator-workers pattern.